**pip told me the `anthropic` upgrade succeeded, so the new SDK must be running. The new functionality still isn't showing up. Should I report a bug?**

Hold off on the bug report. A successful install message doesn't prove that your program loads the new release. When expected features are absent after upgrading the Anthropic Python SDK, the likely explanation is that the Python environment running your code is still on an older version of the package. Add this to the program itself and run it the way you normally do:

```python
import anthropic

print(anthropic.__version__)
```

If the printed number is lower than the release you installed, your code is importing the old copy, and the environment is what needs fixing.